`Connectors.List` and `Plugins.List`, both under `client.Beta.Organization.Analytics`, are beta methods of the Anthropic Go SDK (anthropic-sdk-go). `Connectors.List` sends GET /v1/organizations/analytics/connectors and returns pages of `anthropic.BetaAnalyticsConnectorActivity`. `Plugins.List` sends GET /v1/organizations/analytics/plugins and returns pages of `anthropic.BetaAnalyticsPluginActivity`. Each takes a context and its own query type.

```go
client.Beta.Organization.Analytics.Connectors.List(ctx context.Context, query anthropic.BetaOrganizationAnalyticsConnectorListParams) (*pagination.PageCursor[anthropic.BetaAnalyticsConnectorActivity], error)
client.Beta.Organization.Analytics.Plugins.List(ctx context.Context, query anthropic.BetaOrganizationAnalyticsPluginListParams) (*pagination.PageCursor[anthropic.BetaAnalyticsPluginActivity], error)
```